**My hook adds context but nothing shows in the transcript**

*I echo some project notes from a `UserPromptSubmit` hook in Claude Code and exit 0, but I can't see them in the conversation. Is it failing? Do I have to use JSON?*

A missing transcript entry is normal. On exit code 0 the hook has two ways to add context: stdout that Claude Code treats as plain text, or JSON with an `additionalContext` field when you want more control:

```json
{
  "hookSpecificOutput": {
    "hookEventName": "UserPromptSubmit",
    "additionalContext": "My additional context here"
  }
}
```

Each is injected as a system reminder that starts with the hook's name, and Claude reads both. Neither creates a visible transcript entry, so check the debug log to confirm delivery.